**Q: Anything I should change on my running cluster before upgrading? We're on self-hosted Claude Managed Agents 0.17.0, Kubernetes, deployed with Argo CD.**

Yes. Look at `dispatcher.retentionDays`. On Kubernetes, release 0.17.0 and earlier ones can remove files that a session still depends on whenever this value is greater than `0`. Change it to `0` before the upgrade, and roll that change out to the old release itself. In your case, push it through Argo CD, and teams with a similar tool should use theirs.

One more condition applies after the upgrade. If any agent has been paused, leave `dispatcher.retentionDays` at `0` until the sessions belonging to that agent have run again.